# Test plan: checking a task budget allowlist in Python

A gateway that routes Claude Messages API traffic to several platforms can keep a table of which models are listed for task budgets, the beta feature that gives Claude an advisory token allowance for an agentic loop. The lists nest, so plain Python sets express them, and assertions catch typing errors. The strings below are display names for the gateway's own table.

```python
FOUNDRY_AZURE = {"Opus 5.5", "Opus 5", "Opus 4.8",
                 "Sonnet 5.6", "Sonnet 5.5", "Haiku 5.5"}
AWS = FOUNDRY_AZURE | {"Opus 5.6", "Opus 4.7",
                       "Fable 5.2", "Fable 5.1", "Fable 5"}
SHARED = AWS | {"Mythos 5.2", "Mythos 5.1", "Mythos 5"}
CLAUDE_API = SHARED | {"Mythos Preview"}

assert len(FOUNDRY_AZURE) == 6
assert len(AWS) == 11
assert len(SHARED) == 14
assert len(CLAUDE_API) == 15
assert CLAUDE_API - SHARED == {"Mythos Preview"}
assert not any(m.startswith("Mythos") for m in AWS)
```

**Test 1, six models.** Microsoft Foundry (hosted on Azure) has the shortest list, and those same six Claude models are supported on every platform that offers task budgets.

**Test 2, eleven models.** Claude Platform on AWS lists three Fable, five Opus, two Sonnet and one Haiku model. The last assertion confirms that it contains no Claude Mythos model.

**Test 3, fourteen models.** `SHARED` serves three platforms: Claude Models on Google Cloud (Anthropic managed), Claude Models on Google Cloud (Google managed) and Microsoft Foundry (hosted on Anthropic).

**Test 4, fifteen models.** The Claude API has the widest coverage. Its one addition over the shared list is Claude Mythos Preview, which no other platform lists for task budgets.